# Worked example: scopes for a Zoom user provisioning tool

A developer is building a tool that creates Zoom users, places them in groups and later removes them. The scope strings come from the granular OAuth scopes reference in the partner-built Zoom plugin of the anthropics/knowledge-work-plugins repository, which maps each Zoom API endpoint to its scopes and suffix variants.

The first call, Create users, uses `user:write:user` and is listed only with `:admin` or `:master`. List users (`user:read:list_users`), Get user summary (`user:read:summary`) and Bulk update features for users (`user:write:feature`) share that limit. The developer settles on `:admin`.

Next the tool adds the user to a group with `group:write:member`. The related scopes are `group:read:list_members`, `group:update:member` and `group:delete:member`, plus `group:read:administrator` and `group:delete:administrator` for listing and deleting group admins. Each takes `:admin` or `:master`.

Setup continues with a profile picture (`user:write:profile_picture`) and an assistant (`user:write:assistant`). Later maintenance would draw on `user:update:password`, `user:update:email`, `user:update:status` and `user:read:list_permissions`. Getting and updating the user rely on `user:read:user` and `user:update:user`.

At removal, the tool lists assistants (`user:read:list_assistants`) and schedulers (`user:read:list_schedulers`), deletes one or all of them with `user:delete:assistant` and `user:delete:scheduler`, and deletes the user with `user:delete:user`. All the scopes in this paragraph and the previous one come in unsuffixed, `:admin` and `:master` variants, as most Users endpoints do.

The setup and removal steps produce this list:

```
user:write:user:admin
group:write:member:admin
user:write:profile_picture:admin
user:write:assistant:admin
user:read:list_assistants:admin
user:read:list_schedulers:admin
user:delete:assistant:admin
user:delete:scheduler:admin
user:delete:user:admin
```